Imagine a script written earlier in 2025 that had never changed the model it called, and whose Claude requests all began to fail on October 28, 2025. One explanation matching that date is a model retirement. Anthropic retired a group of models that day and stated that every request to them would return an error. The models in question were the Claude Sonnet 3.5 models.